A teammate pulls a repository whose committed `.claude/settings.json` enables a Claude Code plugin, yet the plugin isn't installed on their computer. That is expected: the committed entry only marks the plugin as enabled for people working in the repository, and it doesn't fetch the plugin for them. Running `claude plugin install <name>@<marketplace> --scope project` in the shell, one time for each clone, completes the setup. Sharing a plugin across a repository this way is what Claude Code calls project scope.